**Checking Office agents monitoring and voice mode**

To see whether a Claude organization has an OpenTelemetry endpoint in place for monitoring Office agents, or whether its voice mode setting is switched on, request its effective settings from the Claude Compliance API with `GET /v1/compliance/organizations/{organization_id}/settings`. Both answers come back as true or false. Voice mode is listed as `voice_mode_enabled`, and the monitoring endpoint is listed as `office_agents_otlp_export_configured`.